OAuth credentials for an MCP (Model Context Protocol) server never become part of an agent definition in Claude Managed Agents. Agent definitions are reusable, so the platform keeps secrets out of them and stores the credentials in a vault instead. What remains on the agent is the declaration of which servers to connect to. That declaration is the `mcp_servers` array, whose entries are limited to `type`, `name` and `url` and offer no field for authentication.